Claude Opus 5.5 served as advisor to Claude Sonnet 5.5, through the advisor tool, in a check that Anthropic ran on September 24, 2026. An advisor is a second model that the working model can consult, and having one is no guarantee of use. Sonnet 5.5 made one attempt on each of 20 SWE-bench Pro coding problems. At `high`, its default effort, it never consulted. At `xhigh`, it consulted on 3 or 4 problems depending on the system prompt, and in each case these were its attempts with the most turns.